**Rewriting tool instructions for Claude Opus 4.6**

Tool guidance for Claude Opus 4.6 should be targeted rather than blanket. Replace a default such as the first line below with the second:

```text
Default to using [tool]
Use [tool] when it would enhance your understanding of the problem.
```

Delete "If in doubt, use [tool]" altogether. Tools that undertriggered (were called too rarely) on previous models are likely to trigger appropriately on Claude Opus 4.6, and that line causes overtriggering, where tools are called too often. Should the model stay overly aggressive after these edits, lower the `effort` setting as a fallback.